A vineyard's harvest planner reads Claude's raw stream and hangs up after the first "stop" it sees. Pickers get "Okay, let's check the weather for San Francisco, CA:" and no forecast follows.

That stop closed one content block, not the message. An example tool-use stream from Claude Opus 5 on the Claude Messages API has this order:

1. `message_start`
2. A `text` block at index 0: `content_block_start`, a `ping`, `text_delta` events, `content_block_stop`
3. A `tool_use` block at index 1: `content_block_start`, `input_json_delta` events, `content_block_stop`
4. `message_delta` with `"stop_reason":"tool_use"`
5. `message_stop`

The planner should read until `message_stop` and use `index` to tell blocks apart. It should run the tool only when the stop reason is `tool_use`. A strict tool call can differ: its input might arrive all at once at the end, and the `tool_use` block can stay open with no `content_block_stop`.